**My Claude research agent fills its context with whole web pages after a few dozen fetches. If I can only change one thing, what should it be?**

Turn on programmatic tool calling, in which Claude calls `web_search` and `web_fetch` from Python code inside a `code_execution` sandbox rather than directly. The June 25, 2026 Claude Cookbook agentic search notebook, which runs `claude-sonnet-5-5` on the Messages API, calls it the single biggest efficiency lever and essential for deep research. One question can issue 50+ fetches. Without programmatic tool calling, every one of those page bodies lands in the context. With it, the model reads the pages in the sandbox and surfaces only what it needs, because just the code's printed summary comes back into the conversation.